**`metrics.md` and `report.html`: checking numbers before they appear**

`metrics.md` and `report.html` are two places where results from an eval of a Claude app get presented, and chat is a third. A number goes into any of them only after a sanity check confirming that every metric on every row is present and plausible. If the check turns up a zero in a column that should never be zero, the output is not shown; the person preparing it stops and treats the value as a runner bug.